The workflow of the Model Context Protocol (MCP) Transports Working Group consists of four steps:

1. Create a core problem statement in the working group repository, `modelcontextprotocol/transports-wg`.
2. Define a solution together with other interested participants.
3. Review the solution and iterate on it to address the group's feedback.
4. Present the solution to Core Maintainers as an SEP, through the SEP process, once the group has reached consensus.

The order matters, since the workflow is problem-first and the SEP comes last.